If Claude is partway through a task in a Slack thread when an admin blocks a host, the running thread doesn't keep the old network rules. Roughly a minute is the window in which the edit arrives, for threads already open and for ones started afterward. Claude Enterprise organizations using the beta Claude Tag API should plan for this timing whenever they change a Bundle's domain entries, its allow and block rules for hosts.